**`FileInputDescriptor` reference implementations (MCP, planned)**

`FileInputDescriptor` is the file input descriptor for which the Model Context Protocol (MCP) File Uploads Working Group plans SDK types and helpers. The group's reference implementation scope also includes data URI encoding and a sample host flow that demonstrates invoking a file picker and substituting the resulting value. All of these are planned deliverables tied to SEP-2356, a proposal with Draft status, rather than pieces of the accepted specification.